Schema-to-grammar compilation adds latency to the first structured outputs request that uses a given JSON schema. On Claude Mythos Preview and on models with a version number of 5.5 or lower, the Claude API compiles each schema into a grammar, and the first use of a specific schema waits while that compilation runs. The API then caches the compiled grammar, so subsequent requests with the same schema are much faster than the first.